A marketing manager wants to know which kinds of work her team can produce in Claude: slide decks, spreadsheets, dashboards, whiteboards. Her administrator has been answering by trying each one himself.

The Compliance API endpoint `GET /v1/compliance/organizations/{organization_id}/settings` has one flag for each of Anthropic's built-in artifact types, telling whether members can create that type:

- `artifact_type_dashboards_enabled` (the Data type, such as dashboards)
- `artifact_type_design_enabled`
- `artifact_type_docs_enabled`
- `artifact_type_motion_enabled`
- `artifact_type_sheets_enabled`
- `artifact_type_slides_enabled`
- `artifact_type_whiteboard_enabled`

The matching admin settings sit under "Artifact types". Two names can mislead. The dashboards flag corresponds to the admin label "Data". The design flag covers only the built-in Design artifact type; standalone Claude Design is reported by `claude_design_enabled`. Limits from a member's role do not show in these flags.